**What does a minimal custom tool definition look like for Claude Managed Agents in Python?**

Add an object to the agent's `tools` list with `"type": "custom"`, a `name`, a `description` and an `input_schema`. Managed Agents is in beta, and the Python SDK call is `client.beta.agents.create`:

```python
agent = client.beta.agents.create(
    name="Weather Agent",
    model="claude-opus-5-6",
    tools=[
        {
            "type": "custom",
            "name": "get_weather",
            "description": "Get current weather for a location",
            "input_schema": {
                "type": "object",
                "properties": {
                    "location": {"type": "string", "description": "City name"},
                },
                "required": ["location"],
            },
        },
    ],
)
```

The resulting agent has exactly one tool, `get_weather`, which takes a required `location` string. It gets no built-in tools, since `agent_toolset_20260401` isn't in the list. Your code runs `get_weather` when Claude requests it and returns the result to the session.